`CacheControlEphemeralTtl::OneHour` sets a 1-hour TTL (time to live) for prompt caching in the beta Rust SDK for the Claude API. It is given to the `.ttl()` setter of `CacheControlEphemeral::new()`, and the resulting value is passed as the cache control in place of `CacheControl::ephemeral()`.

```rust
let params = params
    .cache_control(CacheControlEphemeral::new().ttl(CacheControlEphemeralTtl::OneHour));
```

In this snippet, `params` is a `MessageCreateParams` request.